Cache diagnostics names the point where two Claude API requests diverged, with no payload logging required. Every request includes a `diagnostics` object. The first one sends:

```json
"diagnostics": { "previous_message_id": null }
```

Each later request sets `previous_message_id` to the `id` of the previous response, and the result comes back in the response's `diagnostics` object. Where the platform has the feature, it is the first tool for locating a prompt cache-breaker; on other platforms, diffing payloads is the fallback.